**Advisor and the no-extra-pass rule (Claude Managed Agents, beta)**

An advisor is consulted by a Claude Managed Agents agent in the middle of its turn, while the answer is still being worked out. It sits outside the rule that agents answering one question at a time should avoid extra solvers, checkers, voters and client-side re-check calls. Using an advisor is not counted as an extra pass over the answer. Whether to include one is a separate design choice.